For a member's access in a Claude Enterprise organization to come entirely from group membership, the groups need permission sets attached and the member's role has to be "Custom." The usual order is to build the permission sets, attach them to groups, and switch the members over last. This is the typical workflow for custom roles, the Enterprise plan feature that defines which features members can access.